Roughly once a month, a Claude Desktop 3P user under the Enterprise Admin Console has to renew the Claude sign-in before the app will download configuration changes or report usage analytics again. From Claude Desktop 2.42304.0 onward, the app offers a button for this, labeled **Sign in again**, and the accompanying notice reads either **Your session has expired** or **Your sign-in has expired**.